# MCP working groups

Working groups in the Model Context Protocol (MCP) community are the bodies that deliver concrete outcomes for the project, such as SEPs, extensions, and code. Every working group runs under a charter, and that charter sets three things: the group's scope, its leads, and its operations. Apps, Registry, SDK, and Transports are among the active MCP working groups.